**Triple Whale plugin for Claude: how many tools, and what are they called?**

The Triple Whale plugin, which connects Claude to a user's Triple Whale data, lists ten tools on its Claude marketplace page. In alphabetical order, they are:

- `explain-metric-change`
- `find-sql-examples`
- `get-available-tables`
- `get-date-range`
- `get-shop-info`
- `get-summary-kpis`
- `get-table-schemas`
- `pixel-attribution`
- `run-sql`
- `search-knowledge-base`

Five of the ten names begin with `get-`, and two contain `sql`, namely `find-sql-examples` and `run-sql`. The remaining three are `explain-metric-change`, `pixel-attribution` and `search-knowledge-base`.